Whether you request pages yourself depends on the client you use with the beta Claude Tag API for Claude Enterprise organizations. cURL and the `ant` CLI's `--format raw` leave every page request to you. The CLI otherwise fetches further pages itself, as does the SDK's auto-paginating iterator, so the `limit` page size is no ceiling on total results. This Python loop relies on that iterator and passes Slack's own ID for the workspace:

```python
client = anthropic.Anthropic()

channels = client.beta.organization.claude_tag.slack_channels.list(
    slack_workspace_id="T01ABCD2EFG"
)

# Automatically fetches more pages as needed.
for channel in channels:
    print(f"{channel.id}: {channel.slack.channel_id}")
```